A beekeeping-log app needs a two-level browser: first the containers where its agent keeps notes, then the notes and their earlier states inside a chosen container. The developer writes "list" next to both levels in the access plan.

On Claude Models on Google Cloud (Anthropic managed), the containers are memory stores, and only the top level is a list permission. `memoryStores.list` authorizes `GET /v1/memory_stores` and nothing more. Anything inside a store falls under `memoryStores.get`, including these two listings:

```
GET /v1/memory_stores/{memory_store_id}/memories
GET /v1/memory_stores/{memory_store_id}/memory_versions
```

The browser needs both permissions. Each of the three predefined Google Cloud IAM roles (Admin, User and Viewer) contains both, so `roles/claude.viewer` is enough. It also means that anyone holding the Viewer role can read memories and their version history.